**How do I tell whether prompt caching is doing anything for our Claude API app?**

Check the code, then check real usage. In the request-building code, look for existing `cache_control` breakpoints, the markers that set up prompt caching. That tells you whether breakpoints are in place.

Then see what the usage fields show in practice. `cache_read_input_tokens` counts input tokens read from the cache, and `cache_creation_input_tokens` counts tokens written to it. Finding breakpoints answers only half the question, since the numbers show what happens on your traffic. If the application already logs `response.usage` per request, a representative day of logs turns the cache hit rate into a measurement at zero API cost.